`get_record` is the single tool in this Python example of interleaved thinking, Claude's reasoning between tool calls. Its `input_schema` is an object with one required string property, `id`. The tool goes in `tools` on a Messages API call to Claude Opus 5.6 with summarized adaptive thinking:

```python
client = anthropic.Anthropic()

response = client.messages.create(
    model="claude-opus-5-6",
    max_tokens=16000,
    thinking={"type": "adaptive", "display": "summarized"},
    tools=[
        {
            "name": "get_record",
            "description": "Get a product or supplier record by ID.",
            "input_schema": {
                "type": "object",
                "properties": {"id": {"type": "string"}},
                "required": ["id"],
            },
        }
    ],
    messages=messages,
)
```

Here `messages` stands for the conversation, ending in a tool result.